Two routes are open to someone whose phone number has already verified three Claude accounts, which is the maximum. The first is to enter a different number that has not yet been used for verification. The second frees up the original number for another account, and it depends on knowing which email addresses belong to the verified accounts: log in to one of them and request help unlinking the number from Claude's Support team.